**Q: So I asked Claude to wrap up and clean out the worktree we'd been using, and the removal got refused. I did have a background task going in there, if that matters?**

It does matter. Claude Code 2.1.326 (November 16, 2026) changed the `ExitWorktree` tool to refuse removing a worktree while a background subagent or shell command may still be running in it. The condition is that something *may* still be running there, and your background task fits that description.

There is one exception: the refusal doesn't apply if Claude passes `discard_changes` in the `ExitWorktree` call. Without that parameter, expect the removal to be refused for as long as background work may be running in the worktree.